**Hands-free mode in Claude's voice mode**

Hands-free mode is the default way of talking in voice mode, the spoken-conversation feature of the Claude apps. Claude listens continuously and responds when the user finishes a thought. It is designed to handle natural pauses without cutting the speaker off, so there is no need to rush. Hands-free mode works best in quiet environments. If Claude does interrupt, the user can simply start speaking again, and Claude will stop and listen.